**For Zoom Phone's Carrier Reseller endpoints, my guess is that activating numbers counts as an update rather than a write. Am I reading that correctly?**

You are. The granular scopes reference in the Zoom plugin, a partner-built plugin in anthropics/knowledge-work-plugins, maps Activate phone numbers to `phone:update:carrier_number`. The four Carrier Reseller endpoints and their OAuth scopes are:

- List phone numbers: `phone:read:list_carrier_numbers`
- Create phone numbers: `phone:write:carrier_number`
- Activate phone numbers: `phone:update:carrier_number`
- Delete a phone number: `phone:delete:carrier_number`

Every one takes an `:admin` or `:master` suffix, so activation is listed as `phone:update:carrier_number:admin` or `phone:update:carrier_number:master`.